An AI tool can bring savings to a creative project while also shifting some costs and introducing new ones. Comparing the two sides, and judging honestly whether the new and shifted costs come out smaller or larger than what was saved, is the last step of an exercise in Claude Academy's AI Fluency for Creative Work course. That exercise is the Production Lens Audit.